`external_storage_id` is the string path parameter of the Claude API's beta Update External Storage endpoint, `POST /v1/organizations/external_storage/{external_storage_id}`. It takes the External Storage ID, which starts with `estrg_`, for example `estrg_01SDCCSbTxrXDpWc1phhtcfK`. One exception applies: through Claude Platform on AWS, storage whose `provider_config.type` is `aws` has its bucket ARN as its ID instead, so the ARN goes in this parameter.